# Annotated script: printing a memory's previous text with the Python SDK

This short inspection script for Claude Managed Agents memory stores (beta) shows which stores exist, what happened to one memory, and what that memory said before its latest change. It assumes that `client` is a Python SDK client, `store` is a memory store, and `mem` is a memory with at least two retained versions.

```python
# 1
for memory_store in client.beta.memory_stores.list(include_archived=True):
    print(memory_store.id, memory_store.name, memory_store.archived_at)

# 2
versions = client.beta.memory_stores.memory_versions.list(
    store.id,
    memory_id=mem.id,
)
for version in versions:
    print(f"{version.id}: {version.operation}")

# 3
version_id = versions.data[1].id
version = client.beta.memory_stores.memory_versions.retrieve(
    version_id,
    memory_store_id=store.id,
)
print(version.content)
```

**Block 1** enumerates the workspace's stores. Without the flag, archived stores stay hidden. Java and PHP spell it `includeArchived`, while C# and Go use `IncludeArchived`. Every listed store carries `id`, `name` and `archived_at`.

**Block 2** reads history. A memory version is an immutable record of one mutation, and versions belong to the store, so `memory_id` is the filter that narrows the results to one memory. The newest version prints first.

**Block 3** reads a snapshot. Because of the newest-first order, index `1` is the version just before the latest. The separate `retrieve` call is needed because it adds the full `content` body to the fields that the list already returned.

Compare the arguments in blocks 2 and 3. `list` leads with the store ID. `retrieve` leads with the version ID and receives the store through the `memory_store_id` keyword, and `memory_versions.redact(version_id, memory_store_id=store.id)` follows that same second pattern.

A version is kept for 30 days after it's written, although a live memory's recent versions are always kept. Export versions through the API to hold history longer.